**Our load balancer sends every bare-domain request on to the `www` host. Most HTTP clients just follow that, so it's harmless for Claude Managed Agents webhooks, right?**

It isn't harmless. Anthropic never follows redirects when it POSTs a Managed Agents webhook. A `3xx` response disables the endpoint immediately, on the very first attempt, and that delivery is not retried. The endpoint's `disabled_reason` then reads:

```
auto-disabled: endpoint URL returned a redirect (3xx)
```

Register the final URL, in your case the `www` one, so that your handler answers the POST directly with no hop in between. If the endpoint has already been disabled, remove the redirect from its path and re-enable it in the Console. Events emitted while it was disabled are not replayed.